**`src/app.ts` in the Chat SDK × Managed Agents quickstart**

`src/app.ts` holds the quickstart's four `/api` routes as one platform-neutral Hono app, and every import in it is Web-standard. The host that ships with the project is `src/main.ts`, a local Node server that also builds the page on request. Any other host able to run a fetch handler can mount the same app. It uses `deployedApi()` in place of `api` and serves the page statically, borrowing the esbuild recipe from `bundleApp` in `src/main.ts`. React depends on that recipe's `process.env.NODE_ENV` define, so it must be kept.